When several Claude API requests share the same large document, the first and the later ones can play different parts. The first request has nothing saved to draw on, so Claude preprocesses the document and stores the result, which is a cache write. Subsequent requests retrieve that stored result, which is a cache read. This write-then-read sequence is the automatic optimization provided by prompt caching, and it holds while the cached content is still within its lifetime.